To let an agent act with one particular user's stored credentials in Claude Managed Agents, a beta feature, name that user's vault when you create the session. The vault, a stored set of credentials for third-party services, is referenced by ID in a list. Go spells the parameter `VaultIDs`, C# `VaultIds`, PHP `vaultIDs` and Java `vaultIds`. Python calls it `vault_ids`:

```python
session = client.beta.sessions.create(
    agent=agent.id,
    environment_id=environment.id,
    vault_ids=[vault.id],
    title="Alice's Slack digest",
)
```

Here `vault` holds Alice's credentials, while `agent` and `environment` are existing resources. Because the reference is set per session, another user's session can pass a different vault ID.